**I want to send my plugin's eval report to a reviewer who doesn't have our repo. Will they be able to tell what was tested, or do I have to send the case files too?**

The report is enough for that. In the `report.html` that Claude Code's `claude plugin eval` produces, each case has Prompt and Graders sections placed below its runs. Prompt shows the prompt the case used. Graders shows the rubric or pattern of each grader, meaning each pass/fail check applied to Claude's output. With those, a reader who lacks the suite can see both what was asked and what counted as a good result. The report is also a single self-contained file, so it's the only thing you need to send.